**Consuming `provenance` defensively**

`provenance`, the field that describes how a Compliance API local session message was captured (Claude Enterprise only), should be read by code that tolerates types and reasons it does not recognize. A record with this field set is present but unavailable or unverified; it is not missing. Marker and client-asserted messages begin with a bracketed explanatory `text` block flagged as truncated:

```json
{
  "type": "text",
  "text": "[system prompt content not shown]",
  "truncated": true
}
```